Fixing code with Claude usually takes two kinds of action, changing a file and then running it. In the Claude API, each action has a matching tool. Changes to the file go through the text editor tool, which is meant for viewing and modifying text files. The request to run the result goes through the bash tool, whose commands the application executes. Developers can combine the text editor and bash tools for this edit-and-run pattern.